An independent consultant, Priya, is preparing a planning workbook for a client's apprenticeship program. She usually loses an evening recoloring headers and tidying cells, because a spreadsheet in stock colors looks unfinished in a boardroom.

When she asks Claude to build the program toolkit in Excel, she can put the design quality in the prompt alongside the content. After describing the program and listing the sheets she needs, she adds a closing instruction:

```
Make this consulting-grade with premium formatting, sophisticated
design, and advanced Excel features. Use a professional color
scheme—avoid default Excel colors.
```

That instruction covers the standard of formatting, the use of advanced Excel features and the palette. To judge the result, Priya should open the Excel file itself, since the preview in Claude's chat shows only the basic structure of the workbook.